The grant-rfp-writer skill belongs to Anthropic's Small Business plugin, published in the GitHub repository anthropics/knowledge-work-plugins. Its drafting reference, `small-business/skills/grant-rfp-writer/reference/drafting.md`, opens with the rule "Mechanics first, prose second." Claude builds a compliance matrix, a checklist of everything the solicitation requires, before it writes any part of a grant application or RFP (request for proposals) response. The stated reason is that a technically excellent response that misses a required form scores zero.